Ten seconds is the pause between status checks in Anthropic's end-to-end Python example for the Claude Message Batches API, where requests run asynchronously. The program fetches the batch, tests whether it has finished, sleeps if not, and repeats. Reading outputs waits until that loop is over. Fetching is done by `client.messages.batches.retrieve`, and the finished state is a `processing_status` of `"ended"`.

```python
batch = client.messages.batches.create(requests=requests)

while True:
    batch = client.messages.batches.retrieve(batch.id)
    if batch.processing_status == "ended":
        break
    time.sleep(10)

for result in client.messages.batches.results(batch.id):
    print(result.custom_id, result.result.type)
```